**Looking up async tools support by model**

Async tools on the Messages API let an application answer a slow custom tool call at once and deliver the outcome later, while Claude keeps working. Support depends on the pairing of model and platform, so a team that has already chosen its model can read across one row of this table.

Column A stands for four platforms that share one list: the Claude API, Claude Models on Google Cloud (Anthropic managed), Claude Models on Google Cloud (Google managed), and Microsoft Foundry (hosted on Anthropic).

| Model | A | Amazon Bedrock | Amazon Bedrock (bedrock-runtime) | Claude Platform on AWS | Microsoft Foundry (hosted on Azure) |
| --- | --- | --- | --- | --- | --- |
| Claude Fable 5.2 | yes | no | yes | yes | no |
| Claude Fable 5.1 | yes | yes | yes | yes | no |
| Claude Fable 5 | yes | yes | yes | yes | no |
| Claude Mythos 5.2 | yes | no | yes | no | no |
| Claude Mythos 5.1 | yes | yes | yes | no | no |
| Claude Mythos 5 | yes | yes | no | no | no |
| Claude Opus 5.6 | yes | no | yes | yes | no |
| Claude Opus 5.5 | yes | yes | yes | yes | yes |
| Claude Opus 5 | yes | yes | yes | yes | yes |
| Claude Opus 4.8 | yes | yes | yes | yes | yes |
| Claude Sonnet 5.6 | yes | no | yes | yes | yes |
| Claude Sonnet 5.5 | yes | yes | yes | yes | yes |
| Claude Sonnet 5 | yes | yes | yes | yes | yes |
| Claude Haiku 5.5 | yes | yes | yes | yes | yes |

Every "yes" under bedrock-runtime carries two conditions: the request goes through InvokeModel, not Converse, and the feature is not available in AWS GovCloud.

Six models have async tools in every column: Claude Opus 5.5, Claude Opus 5, Claude Opus 4.8, Claude Sonnet 5.5, Claude Sonnet 5, and Claude Haiku 5.5.